**Skip results after a failure in a browser batch**

A skip result answers a member call that your application didn't run because a previous call in the same turn failed. With the Claude API's browser use tool (`browser_toolset_20260801`), each skipped call receives a separate one, addressed to its own `tool_use_id`. If a `left_click` on `ref_3` fails on a stale reference, the `type` call and the `key` call that follow it each get a block of this form:

```json
{
  "type": "tool_result",
  "tool_use_id": "toolu_01FkP8rTz6uYh2mNq4LsXw7v",
  "toolset_name": "browser",
  "is_error": true,
  "content": "Not executed: an earlier action in this turn failed."
}
```